**Handover memo: maintaining a workspace's inference geo settings**

You are taking over our Claude Platform workspaces, so here is how their inference geography (where the model runs) is governed.

Each workspace has two fields. `allowed_inference_geos` lists the geos that requests may use, and a Messages API call naming an `inference_geo` outside the list fails with a 400 error. `default_inference_geo` applies whenever a call omits the parameter. It has to be one of the allowed geos, and callers can override it with any other allowed geo.

**By hand, in the Claude Console.** Visit `platform.claude.com/data-controls/residency`. Should the **Data controls** page load instead, find its **Data residency** section. Choose the workspace from the dropdown beside the **Data residency** heading, then use the **Allowed** and **Default** menus under **Inference geo**. Finish with **Save** followed by **Confirm**. Menus that are absent or disabled may mean that your role does not permit the edit, and an organization admin can make it for you.

**From a script, with the Admin API.** Both fields go inside the `data_residency` object of a Create Workspace or Update Workspace request:

```json
{
  "data_residency": {
    "allowed_inference_geos": ["us"],
    "default_inference_geo": "us"
  }
}
```

An update preserves whatever you leave out. When you narrow the allowed list, check the current default, and send a new one in the same request if the old value is no longer on the list.

Neither field is configurable on Claude Models on Google Cloud (Anthropic managed).